After canceling a dream and then archiving it, a developer will still find an extra memory store in the workspace. Neither step removes what the dream wrote: cancellation leaves the partial output available for inspection, as a failure also does, and archiving changes nothing about the store. Dreams are the research-preview memory curation jobs of Claude Managed Agents, and the leftover is the dream's output memory store. Getting rid of it is a job for the Memory Stores API.